A monitor started by a Claude Code mod is not shut down when the user stops a running turn, such as with Esc or **Stop**. It keeps running, but Claude Code drops the events it raises from the interruption until the user's next input. The mod can do nothing about those dropped events. This treatment of monitors after an interruption applies in Claude Code v2.1.304 or later.